A newly hired finance manager at a regional logistics firm is asked by the CFO, "How many days until the numbers are final?" She needs a timeline she can sketch on a whiteboard. The close-management skill in Anthropic's finance plugin (knowledge-work-plugins repository) gives one in its month-end close checklist.

It begins with a pre-close phase in the last 2-3 business days of the month. Five close days follow, labeled T+1 through T+5, where T+1 is the first business day after month-end. Two milestones sit near the end. The soft close, when all journal entries are finalized, falls on T+4. The hard close, when the financial statements are finalized, falls on T+5. Following this checklist, she tells the CFO to expect draft statements on the fourth business day and final ones on the fifth. The skill says qualified financial professionals should review all close activities.